**What happens to a retired MCP group's channels and documentation**

Archived documentation and channels marked inactive are the outcome whenever a Model Context Protocol (MCP) group is retired, and this holds for Working Groups and Interest Groups alike. For an Interest Group, the discussion-oriented type, retirement may come when it has stopped being active or is not needed anymore, and the decision rests with Core Maintainers or Lead Maintainers. The governing text is SEP-2149, "MCP Group Governance and Charter Template," a Final Specification Enhancement Proposal created 2025-01-15.